An MCP tool hook, one declared as `type: "mcp_tool"`, never executes when attached to the Claude Code event that fires on `claude --init-only`, `claude -p --init`, or `claude -p --maintenance`. Claude Code skips it every time. Shell command handlers, declared as `type: "command"`, are the sole kind that run there. The event with this restriction is `Setup`.